"I typed `/bg` and got a question instead of my shell prompt," a site reliability engineer tells a colleague. Her Claude Code session had a monitor running when she tried to send the conversation away to run unattended.

The question was the `Background this session?` dialog. Running `/background` (alias `/bg`) moves the conversation into a background session, listed in agent view (`claude agents`, in research preview), but some in-flight work can't move with it. A running monitor is one example, and such work stops. Whenever any of it is running, Claude Code shows the dialog first, so she can confirm before the work is stopped.

She should also consider what her subagents own. Backgrounded subagents normally carry over to the background session, but a backgrounded subagent that owns a monitor stops along with the monitor.